**Q: Is there real code for the MCP Tasks extension that I can read before writing my own?**

Yes. SEP-2663, the Model Context Protocol Tasks Extension proposal (created 2026-04-27, status Final), names mcpkit as its reference implementation. The repository is at github.com/panyam/mcpkit. The implementation is in `core/task_v2.go`, and a usage example is in the `examples/tasks-v2` directory. The SEP links both at commit `02cfbe0d2cada8167b9043b9130804c8638b0aa5`.

The extension, identified as `io.modelcontextprotocol/tasks`, lets a server answer `tools/call` with a task handle that the client polls. SEP-2663 is a historical record of the design as accepted, so use the current MCP specification for authoritative requirements.